# Decision guide: what to set up before interview synthesis in Claude Cowork

Turning interview transcripts into themed findings in Claude Cowork involves a few setup choices. This guide matches each one to a need.

**You want ready-made research skills.** Add the Design plugin. It bundles skills for research synthesis, handoff specs, design critique and accessibility review. Two of them cover different jobs:

- Choose `/research-synthesis` when you have interview transcripts and want them clustered into themed findings with supporting quotes.
- Choose `/design-handoff` when you have a design and need a developer handoff spec.

**Your admin manages plugins and Design isn't available yet.** Skip the plugin. It is optional for this task, and a plain synthesis prompt works without it.

**Your research lives in other tools.** A connector lets Claude work directly with one of your systems, so add one for each tool you want Claude to use. Permissions and access stay under your control.

| Your situation | Connector | What Claude does with it |
|---|---|---|
| The research tracker is in Airtable | Airtable | Reads the tracker so findings, participants and tags stay linked to the source sessions |
| Transcript docs sit in a Drive study folder | Google Drive | Reads the transcript docs and writes the findings doc back |
| A workshop debrief is planned | Miro (optional) | Drops the themes onto a board as sticky clusters |

**You run studies regularly.** Create a project from the study folder, the folder that holds your study files. Your discussion guide, taxonomy and memory then stay attached to it.